A consultant set up a drug protocol project last week and is starting setup again in the same folder. He worries about what will happen to the details he already entered.

The clinical-trial-protocol skill in Anthropic's anthropics/healthcare GitHub repository handles this case in the error handling of its initialization step. The step normally creates `waypoints/intervention_metadata.json`, the metadata file that all later steps use. If that file already exists, the skill tells Claude to display the existing intervention information first and then ask:

```
Intervention metadata already exists. Do you want to: (a) Continue with existing intervention, (b) Create new intervention, (c) Update existing metadata?
```

Claude is then to act on the answer. The consultant sees last week's details before deciding. He would pick (a) to carry on with the same drug, (b) to start on a different intervention, or (c) to revise an entry such as the target population.